**The conclusion of Claude Fable 5.2's reports tends to sit at the bottom, and my manager only skims the top. Can a prompt fix the ordering?**

Anthropic's "Communicating clearly" system prompt text, written for Claude Fable 5.2 final reports and handoffs, addresses order directly:

```text
Put the key points in the first few sentences. Practice progressive disclosure in your sentence order, and do not use undefined references and ideas in line 1 that won't make sense until the reader reaches line 12.
```

Under these instructions the main findings lead, and an early line can't depend on something explained much later. The same text handles how much to include: it asks the model to leave out unnecessary details unless the reader asks, while making sure each message still carries the key context.